**Q: I've run migrations for years and I'd call `git clean` harmless housekeeping. Surely it's the least worrying git command the Claude Code Migration Kit blocks?**

It is the opposite. The Claude Code Migration Kit denies `git clean` "with special prejudice" and names it the single most destructive command for a fan-out, the stage where many agents translate in parallel. The cause is the state of the output files. Translated outputs are untracked files until the batch commit happens, so before that commit the agents' work sits in the worktree outside version control. The rule is part of the kit's `settings.json` template, which denies mutating git commands while allowing `status`, `diff` and `log`.